An on-call site reliability engineer named Owen gets a phone message saying that Claude wants to run something, but it gives him no code to answer with. His teammate's bridge left it out.

With permission relay in a Claude Code channel (an MCP server bridging chat and a session), Claude Code accepts only a verdict carrying an ID it issued, and the terminal dialog doesn't display that ID. The TypeScript handler for `notifications/claude/channel/permission_request` therefore includes `request_id` verbatim in the reply instructions:

```ts
send(
  `Claude wants to run ${params.tool_name}: ${params.description}\n` +
  `${params.input_preview}\n\n` +
  `Reply "yes ${params.request_id}" or "no ${params.request_id}"`,
)
```

`send()` is the bridge's own outbound function that posts to the chat platform, and `params` holds the request fields. Both `description` and `input_preview` should be treated as untrusted. Relay suits only channels that authenticate senders. Channels are in research preview, and Team and Enterprise organizations must explicitly enable them.